**Q: Our logs show a permission being "added" to a custom role that already had it. Is the Claude compliance feed duplicating events by mistake?**

That behavior is intended. A request to add permissions to an RBAC (role-based access control) custom role produces one `rbac_role_permission_added` activity for every permission it asks for, even those the role held beforehand. The design ensures that a retried request still leaves a complete audit record. It also means the activity doesn't prove that the permission was new to the role.

In the Claude Compliance API feed, `GET /v1/compliance/activities`, each such record has `role_id`, `action` (the action permitted on the resource), `resource_id` (the resource's ID) and `resource_type` (the type of resource the permission applies to).